A translation service's developer puts a new glossary extension first in the list she sends, then asks Claude about it in a Slack conversation that's already under way. The extension shows up last in the list, and the ongoing session doesn't have it.

Both results match how Update Bundle Plugins works in the Claude Tag API (beta, Claude Enterprise organizations only). A Bundle is the configuration attached to Slack channels or workspaces. An update can't reorder its plugins: kept ones stay in their existing order, and added ones follow in the order sent. If the Bundle holds A and B, sending `plugin_ids` as C, B, A yields A, B, C.

The new list applies to sessions that start after the update. One that keeps running won't gain an added plugin and might keep a removed one, so test in a new session.